**Investigation skills in the `employment-legal` plugin**

The `employment-legal` plugin in Anthropic's anthropics/claude-for-legal repository has five skills for internal investigations:

```
/employment-legal:investigation-open
/employment-legal:investigation-add
/employment-legal:investigation-query
/employment-legal:investigation-memo
/employment-legal:investigation-summary
```

In that order, they open a new investigation matter; add documents, interview notes or observations to an open investigation; ask questions against an open investigation log; draft or update the privileged investigation memo; and draft an audience-specific summary from that memo.